**Q: I'm building on MCP's `ext-apps` and `ext-auth`. My understanding is that their maintainers can edit those specs whenever they like. Should I be watching for surprise changes?**

That was true under SEP-2133, which let maintainers change an official extension at any time. SEP-3392 (Extension Lifecycle, created 2026-09-25) ended it for these two Model Context Protocol repositories. It classifies both `ext-apps` and `ext-auth` as Stable and moves their specifications to `specification/stable/`. From the point the SEP reached Final status, any change to their published specifications has to wait for a core protocol revision. Their existing published specifications keep their content, and they retain their identifiers and wire behavior. `ext-auth` hosts several extensions, and each of them is classified as Stable.